Project Rainier, the cluster of AWS Trainium2 chips that Anthropic was building with AWS, was expected to exceed the compute behind Anthropic's existing models by a wide margin. On December 3, 2024, Anthropic said the cluster would deliver more than five times the computing power, measured in exaflops, that had been used to train its then-current generation of leading AI models. The figure was a forward-looking statement about a cluster still being built.